**Do I pause schedules from the `postgres` database, like the renames?**

*Still logged in as admin after swapping databases for self-hosted Claude Managed Agents. The backup is from a release after 0.20.0.*

No. On Kubernetes, reconnect to `<database>` as `<role>`, the names from your connection string, and run:

```sql
UPDATE deployments SET paused = TRUE, next_run_at = NULL
  WHERE archived_at IS NULL AND NOT paused RETURNING id;
```

A Docker Compose deployment sends the same statement through the `postgres` service, from the old Compose directory:

```bash
docker compose exec -T postgres sh -c 'psql -U "$POSTGRES_USER" -d "$POSTGRES_DB" \
    -c "UPDATE deployments SET paused = TRUE, next_run_at = NULL WHERE archived_at IS NULL AND NOT paused RETURNING id"'
```

Either way, save the list of paused IDs it returns. The step applies to backups from 0.20.0 or later.